When a Zoom Windows Meeting SDK app is compiled as a Release build in Visual Studio, the debug information option should read `None`; the field is C/C++ → Debug Information Format. Choosing where the executable is written is a separate step, done by entering the desired `.exe` location in Linker → General → Output File. Both instructions appear in the deployment guide of the Zoom plugin for Claude, based on Zoom Windows Meeting SDK v6.7.2.26830.